**A summary built from the wrong material**

Lena runs operations for a chain of bakeries. She asked for a roundup of supplier problems and got one that mixed in complaints from two years ago while missing the team discussion where current issues are logged. She had never said where to look.

Claude Cowork is only as good as the context it is pointed at, so a prompt should name its inputs. That means saying which folder, which channels, which date range and which application Claude should use.

Lena's second prompt is explicit: "Use the Supplier Invoices folder and the deliveries channel in our team chat app, covering March 1 through May 31." It identifies the folder, the channel, the application and the period. She also turns on any connectors that hold this context before handing over the task.